**Annotated listing: one session override, read line by line (Python SDK)**

The call below creates a Claude Managed Agents (beta) session. It assumes an SDK `client` and an `agent` and `environment` created earlier. On Amazon Bedrock, most session samples need changes before they run.

```python
override_session = client.beta.sessions.create(
    agent={
        "type": "agent_with_overrides",            # A
        "id": agent.id,
        "model": {"id": "claude-sonnet-5-6"},      # B
        "system": None,                            # C
    },                                             # D
    environment_id=environment.id,
)
print(f"Model: {override_session.agent.model.id}")  # E
print(f"System: {override_session.agent.system}")
```

**A.** This type marks the object as a set of per-session changes to the agent named by `id`.

**B.** The session runs on `claude-sonnet-5-6` in place of the agent's saved model. A value is the only way to change this field. Writing `None` here would send `null`, and because no session can run without a model, the request would fail with HTTP 400 and `agent_model_required`.

**C.** Python's `None` becomes `null`, which asks for the field to be cleared, so the session starts without the agent's system prompt. Deleting this line would have the opposite effect: the prompt would be inherited.

**D.** The keys `tools`, `mcp_servers` and `skills` are absent, so all three keep the values of the referenced agent version. To clear a list field, send `null` or an empty array. That always succeeds for `skills`, as it does for `system`, whereas `tools` and `mcp_servers` can be cleared only under conditions.

**E.** The `agent` object in the response (`Agent` in C# and Go) is the resolved configuration, with overrides already applied. Its `id` and `version` still name the base agent and version, which ties this session to its origin.